**`manifest_error`, `manifest_error_code` and `total_plugin_count`**

`manifest_error` and `manifest_error_code` are fields of the plugin marketplace validation report returned by the Claude Enterprise Plugins API. They are set when nothing could be validated, which happens if the source could not be read or if `marketplace.json` is missing, malformed, or over a limit. `total_plugin_count`, in the same report, gives the number of plugins that `marketplace.json` declares. Its value is `0` when that file could not be read.